**If two agents write the same MCP resource at once, won't one silently overwrite the other?**

That lost-update problem is what the MCP Filesystems Working Group intends to address with optimistic concurrency control. Its charter commits to specifying how two writers to the same resource avoid losing an update. It also covers creation: the group will specify how a client creates a resource under a create-if-absent precondition. Both are part of the group's planned Extensions Track SEP work on Resources, alongside the create, update and delete operations it plans to define.